**Where does a hillclimb eval report keep track of attempts that failed, and can I break them down by cause?**

Look at the variant's `errors` object in the `hillclimb/v2` `state.json`. It covers failed attempts from `errors.jsonl` together with rows marked `status:truncated`, and it has this shape:

```ts
errors?: { total: number, by_class: { [cls]: number }, truncated: number }
```

`by_class` is the breakdown you want: each key is an error class and each value is a count. In `report.html` the tally appears as a "WARNING N not scored" badge on the variant. Failed and truncated attempts are never included in the variant's means, so read the badge alongside the averages to see how many attempts they leave out.